An editor at a newsletter company is considering an automated drafting service. Her concern is that weak drafts will reach writers, or that drafts will follow house style while sounding nothing like the person who asked for them.

Spiral by Every handles this with outcomes, the Claude Managed Agents feature in which output is evaluated against a rubric describing success. Writing quality is Spiral's core value, so it uses outcomes to enforce that quality. Each draft is scored against a rubric with two ingredients: Every's editorial principles and the user's voice. Both are pulled from memory, the Managed Agents feature that lets an agent capture what it learns as it works. Only drafts that clear the bar are returned to the user. Anthropic described this setup in its May 19, 2026 announcement.